Cache diagnostics has nothing to report on a conversation's first turn in the Claude Messages API. That turn opts in with this request field:

```json
"diagnostics": {"previous_message_id": null}
```

No earlier message exists to compare against, so the response's `diagnostics` value is always `null`. `cache_read_input_tokens` is normally zero as well, because this request writes the prompt cache instead of reading it. Both values are expected at this point, and the turn calls for no troubleshooting.